"Check the server certificate" is a gate in the "Your own server certificate" option of a Claude Enterprise MCP tunnel: continue only if the check passes. It follows the step where you and an Owner add the certificate authority (CA) to the tunnel, and all of this happens before you deploy. After a pass, replace the `certificates` block in the Helm `values.yaml` and create the Secret from the directory that holds the certificate and its key.

```yaml values.yaml
certificates:
  serverCertSecret: tunnel-tls
```

```bash
kubectl -n mcp-tunnel create secret generic tunnel-tls \
  --from-file=tls.crt --from-file=tls.key
```